A hand-written tile reader for the beta Access Transparency transparency log can hit a request that worked earlier and now returns `404`, with nothing missing from the log. This can happen when the URL named a partial width and the tile has since filled. The fix is to request the full tile, without the `.p/{width}` suffix. Standard tlog-tiles clients do this already; custom Compliance API code has to implement the partial-tile fallback itself.